**Follow-up work for an agent that has stopped**

An agent finished a refactor this morning, and now you want it to update the docs in the same session. Claude Managed Agents (beta) keeps sessions between interactions, so the follow-up is sent exactly like any other instruction. Production code should look up the stored ID of the session it wants to continue and use it in the request. In Python:

```python
client.beta.sessions.events.send(
    session.id,
    events=[
        {
            "type": "user.message",
            "content": [{"type": "text", "text": "Update the docs to match the refactor."}],
        },
    ],
)
```

The event that resumes the idle session is a plain `user.message`.